# **Try again** and **Go back** on the `Your context window is full` card

**Try again** and **Go back** are the ways forward from the `Your context window is full` card in the Claude tab of Claude Desktop on third-party (3P). After the cause of the failed summary request is fixed, **Try again** compacts the conversation (shortens it by summarizing) and finishes the stopped turn. While summary requests still fail, **Go back** removes the user's last message and returns its text to the message box, so the user can continue with a smaller request.